A quiet month doesn't make the next one bigger. A Claude Ultra subscriber who spends nothing still has only that cycle's $200 USD after the refresh, because leftovers lapse at the end of each billing cycle and new credits land shortly after the plan payment is processed. For annual plans, both delivery and expiry happen monthly. This no-rollover rule applies to the API credits included with Claude Max, Ultra, and Team plans.